**Q: How does `/review <pr>` in Claude Code relate to `/code-review`? I can't tell whether they run different reviewers.**

Claude Code 2.1.186 changed `/review <pr>` to use the same review engine as `/code-review medium`. After that change, these two commands rely on one engine:

```
/review <pr>
/code-review medium
```

In the first command, `<pr>` stands for the pull request you want reviewed. The match is specifically with `/code-review` run with the `medium` argument, so that is the right comparison when you want to know what powers a `/review <pr>` run on version 2.1.186.